A `SessionStore` adapter lets a hosted Claude Agent SDK deployment persist session transcripts across hosts. By default, transcripts are written to the container's filesystem under `~/.claude/projects/`, or to the `projects/` directory under `CLAUDE_CONFIG_DIR` when that variable is set, and they do not survive a container restart, a scale-down, or a move to a different node. When one shared container serves multiple tenants and a `SessionStore` is passed, each tenant should get its own storage location, such as a separate key prefix in the adapter.